Claude Sonnet 5.6 bills a prompt cache read at 5% of its base input price, which turns $2 per million tokens into $0.10. Claude Sonnet 5.5, Claude Opus 5.6, and Claude Opus 5.5 use that 5% rate as well. The rate is not universal. Claude Fable 5.2, Claude Fable 5.1, Claude Mythos 5.2, and Claude Mythos 5.1 charge 2.5% of base input for a cache read, and any model outside these two groups charges 10%.